Roughly $10K a day was saved on model spend after one Claude customer reworked its prompt caching. That sum corresponds to an 18–19% drop in overall model spend and a 22% drop in input spend, achieved as the share of input tokens served as cache reads climbed from about 30% to 65%. These figures belong to Dust, the European agent platform profiled in an Anthropic case study.